Tomasz maintains a sales team's internal dashboard, which receives event notifications from Zoom. The notifications have stopped being handled, and a colleague has already offered three guesses at a fix. Tomasz wants to know which part is broken before he changes anything.

The debug-zoom-integration skill in the partner-built Zoom plugin for Claude (repository anthropics/knowledge-work-plugins) is written for that approach. Its description says to use it "when auth, webhooks, SDK joins, MCP transport, or real-time media workflows are failing and you need to isolate the layer before proposing a fix." Tomasz's event notifications fall under webhooks, one of those five kinds of failure. The others are authentication, joining through a Zoom SDK, the transport of an MCP connection, and real-time media. Whichever it is, the skill's aim is the same order of work: find the failing layer first, and propose the fix afterward.